A publisher of illustrated field guides wants readers to question a whole book, such as asking which ferns in chapter nine grow in shade. The prototype cuts the book into snippets and drops the plates, because the developer fears that sending everything would make replies slow.

Claude prompt caching makes the full-text approach practical. Complete long-form material, images included, can go in the prompt without increasing response latency, so users can ask questions of entire books, papers, documentation or podcast transcripts. The developer places the book at the start of each Messages API request, marks its last block with `"cache_control": {"type": "ephemeral"}`, and adds the reader's question afterward. The text and images must be identical on every call.

The same pattern serves coding assistants, which can keep relevant sections or a summarized version of a code base in the prompt to improve auto-complete and code base Q&A.